# Design note: accurate labels in a remote session transcript viewer

A viewer built on the Compliance API's "Retrieve remote session messages" endpoint turns field values into short labels. Three fields invite labels that claim more than the data says.

**`content_unavailable`: label it "withheld", not "blank".** The flag is true when stored content could not be returned, either because decryption failed or because it exceeded the server's per-event size bound, and `content` is then empty. The viewer should not assume that every flagged entry is a message. The flag is also true on a non-message entry that stands in for stored records this endpoint does not return. When a session is returned as the messages of the user's chat, the flag covers a message with withheld text and an entry standing for withheld tool calls.

**`authority`: label it "treated as", not "sent by".** The field sits in a message's `delivery` when its type is `poll_event`, an event delivered with or without a Poll tool call, such as another person's Slack message, another bot's post, a wake-up, or an event from a subscribed source. Suitable wording follows the four values:

- `human_principal`: a person trusted to direct the session on its user's behalf.
- `human_other`: a person not treated as directing the session for this event.
- `peer_agent`: treated as another agent.
- `world_event`: treated as something observed rather than sent, which includes a Claude session's Slack post.

Null means that the server recorded no class, or one this API version does not list.

**`caller_permission_mode`: label it "mode sent with this request", not "session mode".** It appears on control blocks with the `subtype` `remote_tool_call`, which record requests the server sent to the user's computer. Values include `default`, `plan` and `acceptEdits`, and the value can differ from the session's own mode. A session that bypasses permissions shows `auto` or a stricter mode.